After a reorganization, a university lab's systems manager detached a Bundle from a Slack channel and attached it again a week later. Her inventory spreadsheet lists each attachment by identifier, and she wants to know whether that row is now out of date. It is not. In the Anthropic Terraform provider, the read-only `id` of an `anthropic_beta_claude_tag_bundle_target` resource starts with `btgt_`, and the same Bundle and target always give the same `id`, including after a detach and a new attach.

The identifier is also unique: no two Bundle Targets, each being one Bundle attached to one Slack channel or workspace, share it. A different Bundle on that channel would have a different `id`.